Anthropic's Founder's Playbook says that externalizing domain knowledge with Claude helps a founder encode industry-specific edge cases into a product. Its illustration is medical billing: a generalist AI tool breaks on 340B drug program claims, while the founder's specialist tool has specific logic for them. The playbook adds that Claude Code helps translate the common frustrations of professionals in the field into validation logic, prompt refinements or an MCP integration with a niche industry system that competitors haven't heard of.